**Designing an MCP App for the Open external link modal**

The **Open external link** modal can still appear in Claude after a directory connector has configured its allowlist, so the MCP App should remain usable when it does. Web destinations missing from the allowlist, or added since the last published directory update, show the modal. Requests without user activation don't bypass it. The app may also run outside the Connectors Directory during development or in self-hosted deployments, where custom and local connectors can't declare an allowlist.